**Q: We're buying Claude through AWS, so I've been planning around Bedrock's reduced feature set. Do those gaps apply to Claude Platform on AWS too?**

No. Amazon Bedrock is run by AWS and offers a feature subset. Claude Platform on AWS is operated by Anthropic, so treat it as the first-party Claude API with same-day parity, and don't carry Bedrock's availability limits over. Per-feature exceptions are tracked separately, so check availability for anything you depend on.

Managed Agents differs from first-party in only three ways:

1. A session can run autonomously, without user events, for at most 6 hours before it needs reauthentication.
2. Sessions on self-hosted environments can't attach memory stores.
3. Self-hosted workers authenticate with IAM/SigV4 or an AWS-Console API key, plus the `AnthropicSelfHostedEnvironmentAccess` managed policy.